Kwame coaches a university moot court team whose problem draws on awards from several countries, some written in languages his students do not read well. The students need to work out which arguments succeeded and back each point with a citation that checks out.

Jus AI by Jus Mundi (Light Mode), listed in the Claude marketplace, is aimed at this kind of work. According to Jus Mundi's listing, the product joins two things: what the company calls the world's largest curated arbitration database, and the agentic intelligence of Jus AI, its AI offering. Jus Mundi says this pairing helps users analyze cases, identify winning arguments and deliver verified citations across multiple jurisdictions and languages. Kwame notes that these are the vendor's claims, then adds the listing to Claude so the team can use its `legal_research` tool.